To learn how organizations were using AI agents and where they saw opportunity in 2026, more than 500 technical leaders in the United States were surveyed in late 2025. They came from companies of various sizes and industries, and the questions addressed both current adoption patterns and future plans. Anthropic carried out this survey together with Material, a research firm, and published the results as The 2026 State of AI Agents Report.